**Review comments on a Claude Tag rollout plan for GitLab**

> *Plan: "Save the GitLab connector now and decide later which channels get it."*

Reverse that order. This would be our first GitLab credential added from the **Claude's connectors** tab, and in Claude Tag the first credential for a service added there is on in every workspace and channel as soon as it is saved. Any narrower reach should be worked out before anyone clicks **Connect**.

> *Plan: "Install the Claude app on GitLab, as we did for GitHub."*

The Claude GitHub App, installed separately, is how GitHub authenticates. GitLab authenticates with a service account's personal access token instead. The self-hosted paths differ too: GitHub has the GitHub Enterprise setup, while a self-managed GitLab hostname goes under **Advanced > Allowed websites** in the connector form.

> *Plan: "Launch is blocked until we have a GitLab plugin."*

It is not blocked, because the connector works with no plugin. If our plugin marketplace includes a GitLab plugin, we can add it on the **Skills and plugins** tab and pair it with the connector so Claude knows how to call the GitLab API.

> *Plan: "Claude will hand back GitLab work as drafts, the same as on GitHub."*

Please correct this expectation. Draft pull requests authored by the Claude GitHub App are the GitHub behavior. On GitLab, Claude Tag manages issues and comments on merge requests through the API.